Who will be using the safeguards decides which instructions apply on Amazon Bedrock. An organization adopting Enterprise Frontier Safeguards (EFS, in beta on Bedrock) for itself follows the regular Bedrock setup path through AWS. A company that wants to make EFS available to its own customers should skip that path's setup page and turn to the guide named "Offer Enterprise Frontier Safeguards on Amazon Bedrock".